# Worked example: checking a plugin's skill in the Python Agent SDK

A developer keeps a plugin named `my-plugin` next to a Python script and a second plugin elsewhere on disk. Plugins extend Claude Code with custom functionality that several projects can share, and the Claude Agent SDK loads them in code from local directories. The plugin `my-plugin` contains a skill called `greet` and a command called `custom-command`. The developer wants to see the names under which they are available.

```python
import asyncio
from claude_agent_sdk import query, ClaudeAgentOptions, SystemMessage


async def main():
    async for message in query(
        prompt="Hello",
        options=ClaudeAgentOptions(
            plugins=[
                {"type": "local", "path": "./my-plugin"},
                {"type": "local", "path": "/absolute/path/to/another-plugin"},
            ]
        ),
    ):
        if isinstance(message, SystemMessage) and message.subtype == "init":
            print("Plugins:", message.data.get("plugins"))
            print("Skills:", message.data.get("skills"))
            print("Commands:", message.data.get("slash_commands"))


asyncio.run(main())
```

`ClaudeAgentOptions` takes the plugins as a list of dictionaries, and `async for` walks through the session's messages. The condition selects the system initialization message, a `SystemMessage` with the subtype `"init"`, whose `data` holds the three values being printed.

When `my-plugin` loads successfully, its skill appears under `skills` as `"my-plugin:greet"`, with the plugin name as a prefix. Under `slash_commands`, the command carries the same prefix, as `"my-plugin:custom-command"`, and `"my-plugin:greet"` is listed there too, alongside entries such as `"compact"` and `"context"`.

The prefixed name is the one to use for a direct call. Claude invokes plugin skills autonomously when they are relevant, and the form `/plugin-name:skill-name`, here `/my-plugin:greet`, invokes a skill explicitly.